**Q: My Claude agent already has a todo list tool for planning. If I add the advisor tool, which one should go first? And does Anthropic's recommended prompt sort that out for me?**

The advisor should go first, and you have to write that part yourself. The advisor tool (beta, `advisor_20260301`) lets the executor, your faster working model, get a plan from a stronger model. When an agent has other planner-like tools, prompt the executor to consult the advisor before using them, so the advisor's plan feeds into the todo list.

Anthropic's suggested system prompt reinforces calling the advisor early. On top of it, add a sentence of your own that points at your planner tools, such as:

```text
Call advisor before you use the todo list tool.
```